**Making a hook run a single time**

*Is there a way to have a Claude Code hook do its job once and go away? I tried `"once": true` in my settings file and it kept firing.*

The `once` field is honored only in skill frontmatter, so a settings file ignores it. In a skill, setting `once` to `true` lets Claude Code remove the hook after a successful run. If the hook is on a tool event, match one tool's name, such as `Bash`.

An unsuccessful run doesn't use the hook up. When a synchronous run fails, times out, or exits with code 2, the hook runs again on the next matching event. On Claude Code v2.1.359 or later, a `command` hook also runs again after it returns a JSON block or deny decision.